**Briefing: why Rakuten's leadership backed Claude Code**

**Decision.** Rakuten ran pilot implementations of Claude Code, Anthropic's coding tool, and they were successful. According to Anthropic's case study of the company, Rakuten's leadership then committed to scaling access to Claude Code across its massive developer organization. Rakuten has thousands of developers serving millions of customers.

**How Rakuten frames it.** Manoj Desai, Manager at Rakuten's AI Empowerment Section, put the company's view in one sentence: "Claude Code is not just a tool—it's part of our AI journey." Desai also credited Claude Code for speed, saying that time to market had been "significantly brought down." The case study reports that the average time to market for new features fell from 24 working days to 5 days, a 79% reduction.

**The values behind the journey.** Anthropic writes that this journey rests on values that Rakuten and Anthropic share around developing helpful, honest and harmless AI. Its stated aim is to responsibly transform how software is created and delivered to customers.

**What persuaded leadership.** The case study names two things that together convinced Rakuten's leaders that Claude Code could transform their development process. One was a seven-hour autonomous coding session on the open-source vLLM library, whose result reached 99.9% numerical accuracy compared to the reference method. The other was Anthropic's commitment to responsible AI, which aligned with Rakuten's own values.

**Attribution.** The quotations are Desai's. The descriptions of the leadership commitment and the shared values are Anthropic's, from its customer case study.